**Q: New to Claude on the JVM. If my tool's function throws, say because a file is missing, do I have to turn that into something Claude understands?**

No, the Claude Java SDK's tool runner does that for you. The runner is the beta helper that executes tools when Claude asks for them. Any exception thrown from a tool's function is caught and automatically converted into a tool result marked `is_error: true`, which goes back to Claude.

The limit is that Java doesn't currently support intercepting that error before it's sent. If you want to decide what Claude reads about the missing file, catch the exception within the function and return content of your own. Log it there too, because the Java SDK doesn't log a failed tool.